**Why doesn't my path rule match from the repo root?**

*My `.claude/settings.local.json` sits at the repository root, so I figured paths in it are resolved from there too. But when I start Claude Code in a subdirectory, a rule beginning with `/` seems to point somewhere else. What gives?*

That assumption is the problem. The location where Claude Code keeps the local settings file and the point where its paths anchor are separate things. Even with the file stored at the repository root, a permission rule starting with `/` is anchored at the session's primary working directory. A relative sandbox path in the file works the same way.

Write such rules with the session's primary working directory in mind, not the top of the repository.